# Worked example: who sent this flagged message?

A reviewer fetches four flagged messages with the Compliance API's `GET /v1/compliance/review/items/{item_id}` (beta, Claude API) and reads the `actor` field, which says who each message is attributed to.

**Item 1** has a `user_actor` with a `user_id` and a null `email_address`. A user actor can be any of three people: the signed-in user who sent the message, the user that the sending API key is linked to, or the creator of a key in a Claude Code Workspace. The email is null here because that field is filled only for a current member of an organization that the API key can read.

**Item 2** has an `api_actor` with an `api_key_id`. This type is used when there is no user and no service account to attribute the message to. A message attributed to a service account would carry a `service_account_actor` with a `svac_...` ID.

**Item 3** has a `federated_actor`, a cloud identity that sent the message through Claude Platform on AWS or through Claude Models on Google Cloud (Anthropic managed). Its `provider.type` is `aws`, with an `account_id` and a `signed_principal`. The `subject` is the ARN of the caller's session, or of its IAM principal when no session exists. A role session's ARN ends in the session name, which the caller may have picked. `provider.signed_principal` is the IAM principal ARN that AWS signed. A `gcp` provider would carry a `project_number` instead.

**Item 4** has a null `actor`, so no sender was recorded.